**Questions on every intranet click**

Staff at a regional museum tell their help desk technician, Olu, that Claude asks for approval before each action on internal sites. Olu wants to know whether something is broken in Claude Desktop on third-party (3P).

Nothing is broken. For a site on the private network, Claude Desktop asks before each action in the built-in browser. Four exceptions exist:

- The user adds the site under **Allowed sites** in settings.
- In a thread of a project with a project chat, the user chooses **Allow for this session** (20.12914.0 or later).
- In a Code session on the device, the user selects **Allow for this session** or uses bypass permissions mode (19.28495.1 or later).
- In a Code session on the device, the user chooses **Always allow** on the question (20.12914.0 or later).

Each exception has its own conditions. None applies where `mcpPersistentAlwaysAllowEnabled` is `false`, so Olu checks that key first.